**Why would a sandbox try to connect to 1.1.1.1?**

*We're turning on `gateway` mode for self-hosted Claude Managed Agents on Kubernetes, and someone mentioned that sandboxes probe `1.1.1.1` at boot. Is that expected?*

Yes, it's one of the startup checks, which confirm that blocked addresses can't be reached. In `closed` and `gateway` egress modes, a sandbox tests internet access at `1.1.1.1` and at the IPv6 address `2606:4700:4700::1111`, on TCP ports 53, 80, and 443. If it can connect, it doesn't start.

One related check doesn't apply to you. The cluster DNS test, which tries the servers listed in the pod's `/etc/resolv.conf` on TCP port 53, runs only in `closed` mode and is not part of the `gateway` checks.